When a group was made and when it last changed are both reported by List Compliance Groups, the `GET /v1/compliance/groups` endpoint of the Claude API. The times follow RFC 3339, as in `2025-03-12T18:22:41.123456Z`, though a client has to handle a null value for either of them. Creation time is stored in `created_at`, and the most recent update is stored in `updated_at`.